A Claude Code session never has its start held up by the plugin that handles `AGENTS.md` files. The start event is passed along at once, and the usage row recording the configured mode goes out without being awaited, whichever mode is set. One more thing happens on the first start after the module loads: if a value is still stored under the older option key `projectInstructions`, the way it is being read gets logged. All of this is the work of the `session.start` hook in the agents-md mod.